An operations analyst at a small fabricator can export the schedule every night, but the plant has no file of routings or changeover times. She asks whether the morning report can still suggest moving a late job.

It can, with a stated limit. In Anthropic's Claude for Manufacturing plugin, the reschedule proposal from the `daily-production-report` skill depends on the schedule export and on changeover or routing data. The skill's file `reschedule-scope.md` sets the behavior by what is available. With the schedule export and routing data, the skill proposes the move fully traced. With the schedule export but no routing or changeover data, which is this analyst's case, it proposes the move and states that changeover time was not accounted for.

The file treats that as degradation rather than omission: the missing cost is named explicitly, so the move does not read as free.